**`keep-names.sh` or `cp` failed: rerun only those two**

`keep-names.sh` records database and volume names in `.env`, and `cp` copies files into the new directory, as part of preparing a new self-hosted Claude Managed Agents release on Docker Compose. An error from either one calls for a narrow retry. Save your edits to the new `.env` and `compose.config.yaml`, act on what the error says, and run just that pair again from the old Compose directory in the same terminal. Skip the archive extraction, since repeating it erases any fix you made to the new `docker-compose.yml`.